**Explicit cache breakpoints and message threads**

Explicit cache breakpoints are set by placing `cache_control` on individual content blocks, which lets you pick exactly what Claude prompt caching (reuse of a prompt prefix from a recent request) stores. Message threads, a Messages API feature, send only the new messages with each request. They give long-running agents a faster time to first token, particularly in long conversations.